**A "cleared" setting that came back enabled**

An update meant to remove dynamic workflows from an agent can leave them turned on. That happens in the Claude Managed Agents beta when the update sends `"workflows": null`, because `null` means "take the default" and the default is enabled. Sending `"subagents": null` enables delegation for the same reason, even if it had been off. To keep either ability off until you deliberately update the agent again, send `{"type": "disabled"}` for that setting in the `multiagent_20261001` block. That block type isn't offered on Amazon Bedrock.